Ingrid, a PhD student, writes a methods paragraph for every assay she runs, working from scribbled bench notes. She has considered asking Claude for drafts but worries about details slipping in that she never recorded.

A Claude skill, meaning written instructions that Claude opens when a job matches them, can be scoped to address that worry. Claude Academy's AI Fluency for Scientists (beta) course offers the "methods paragraph" example: turn these bench notes into the methods paragraph for this one assay, use only what is written, and list what is missing.

The job recurs with each assay, and an AI drafts well from notes. Limiting the draft to what appears in the notes is what makes it verifiable, since Ingrid can compare it against her own pages, and the list of gaps shows her what still needs filling in.